**I marked a matter as clean-team in the commercial-legal plugin. What am I meant to write in the confidentiality notes?**

The `matter.md` template in the commercial-legal plugin's matter-workspace skill (anthropics/claude-for-legal) ends with a section titled "Notes on confidentiality". It is filled in when the matter's confidentiality level is heightened or clean-team, the two levels other than standard. Three things belong there: why the matter has that level, who may see the matter files, and whether cross-matter context is permissible even if it is globally on. Cross-matter context refers to the `Cross-matter context:` flag in the practice-level CLAUDE.md, which governs whether a skill may read files from other matters' folders.